After two weeks of evenings, hobbyist programmer Olu has finished a small agent built on the Claude Agent SDK. It seems to run, but he works alone and has nobody to review it. He wants to know what to type to get feedback.

With the Agent SDK Dev plugin, the review starts from a plain request to Claude rather than a slash command. After development, Olu asks:

```
Verify my Agent SDK application
```

This runs comprehensive checks on the application, and he receives a detailed report with recommendations. The checks are carried out by the plugin's verification agents, which compare the application against best practices. The plugin's slash command, `/new-sdk-app`, belongs to the other end of the lifecycle, where it creates a new project.